# Briefing for Counsel: Questions About the policy-monitor Skill

**What is it for?** The policy-monitor skill belongs to the ai-governance-legal plugin in Anthropic's claude-for-legal GitHub repository, and its job is keeping the AI policy in line with practice. It either sweeps saved AI impact assessments (AIAs), triage results and vendor reviews each week for policy drift, or answers a direct query about a new AI practice that the company proposes.

**What does drift look like?** The skill describes three cases in which the policy sits unchanged. A vendor AI agreement may allow data processing the policy never mentions. A triage result may rate a new deployment category as conditional, with a disclosure requirement. An AIA may approve a new use case on the condition of human oversight.

**How do people call it up?** Requests such as "policy sweep", "run the policy monitor", "does our AI policy cover this" or "we want to start doing X — does the policy need updating" are meant to trigger it, as is a recurring schedule.

**Does it run weekly without setup?** It does not. Users create a recurring reminder in their own scheduler to run `/ai-governance-legal:policy-monitor` each week. Scheduled execution depends on a scheduled-tasks integration that is not bundled with the plugin.

**What does the reviewer have to do after a sweep?** The reviewer needs to acknowledge the results, for example with "results reviewed" or "sweep acknowledged". The skill instructs Claude to leave the `Last policy sweep` and `gaps_found` fields alone until that happens. Its reasoning is that an early update would let a sweep nobody reviewed roll forward silently, and the next sweep would pay no attention to those same gaps. Once acknowledged, the date recorded is the acknowledgment date, and `gaps_found` counts that sweep's REQUIRED gaps (policy misrepresents practice) plus its ADVISABLE gaps (policy is silent).